As its name says, tool result clearing clears old tool results. It is one of the strategies that context editing offers on the Claude API, and it is aimed at agentic workflows. In such workflows each `tool_result` block passed back to Claude counts toward the context window and is carried forward into later turns. Context editing has a sibling strategy for thinking blocks from earlier turns, called thinking block clearing.